**How to chunk text by character count with overlap in Python**

A RAG (Retrieval Augmented Generation) system retrieves pieces of documents, called chunks, and inserts them into a prompt. The simplest way to make them is size-based chunking, which gives every chunk roughly the same number of characters or words. It is easy to implement and behaves reliably across document types.

**Step 1: Know the weaknesses.** A cut at a fixed length ignores meaning. Words break mid-sentence ("significant" can become "signific" and "ant"), a chunk loses the text around it, and related content may be spread over several chunks.

**Step 2: Add overlap.** Let each chunk carry some characters from its neighbors, so that information at a boundary isn't lost. Some text is then duplicated, a cost that the better context usually justifies.

**Step 3: Implement it.** This function comes from the Claude Academy course "Claude with Amazon Bedrock":

```python
def chunk_by_char(text, chunk_size=150, chunk_overlap=20):
    chunks = []
    start_idx = 0

    while start_idx < len(text):
        end_idx = min(start_idx + chunk_size, len(text))
        chunk_text = text[start_idx:end_idx]
        chunks.append(chunk_text)

        start_idx = (
            end_idx - chunk_overlap if end_idx < len(text) else len(text)
        )

    return chunks
```

The `min` call keeps the slice inside the text. After each slice, `start_idx` steps back by `chunk_overlap` characters, unless the end has been reached, in which case it becomes `len(text)` and the loop stops.

**Step 4: Use it where format is unknown.** Because it works with any document type, character-based chunking is the most reliable fallback. It is often the safest option for files that users upload with no guarantees about formatting.